**What goes into the final re-run**

A final re-run closes the measuring in an eval-based latency search for a Claude API workload. Its lineup is fixed: each of the two chosen results, as many as two configurations tied with each result, and the baseline, which is the current setup. They run in a fresh full pass. If some eval tasks were set aside during the search, the pass uses those tasks. The numbers this pass produces are the ones that get reported.